A developer maintains a travel-planning agent that calls the Claude API repeatedly, looking up flights and hotels between calls. Each call looks quick in her logs, but travelers wait a long while for an itinerary.

Her logs record time to finish, sometimes called TTLT, which is how long until one Claude response is complete. For a single request and reply, that measure describes when the full answer is in hand. For an agent, the wait that matters is the whole task: every call in the loop, plus everything between the calls.

She should start the clock when the traveler submits the request and stop it when the itinerary is done. That span takes in all the Claude calls and also the flight and hotel lookups, network time, queues, retries and her own processing. Per-call timings then serve as a breakdown of that total.